Dev, a freelance consultant, is on a call with a client who asks how one of their trusted login providers is set up in the Claude API. He has a terminal open and no wish to write a program for a single lookup.

One curl command against the Get Federation Issuer endpoint does it. The endpoint retrieves a federation issuer, a registered external OIDC identity provider, by its `fdis_...` ID:

```bash
curl https://api.anthropic.com/v1/organizations/federation_issuers/$FEDERATION_ISSUER_ID \
    -H 'anthropic-version: 2026-10-21' \
    -H "Authorization: Bearer $ANTHROPIC_API_KEY"
```

Dev sets `FEDERATION_ISSUER_ID` to the issuer's ID. The second variable's name can mislead: the bearer credential has to be an OAuth access token with the `org:admin` scope, not an Admin API key, which this endpoint does not accept. Such a token comes from `ant auth login --scope org:admin` or from a workload identity federation rule.